An old launch script on Malik's workstation still names a model from the Opus 4 generation. He is surprised that the session reports a newer model than the one he asked for.

```bash
claude --model claude-opus-4-1
```

This is Claude Code's default behavior on the Anthropic API. A session started there with a Claude Opus 4 or Opus 4.1 ID, such as `claude-opus-4-1`, runs on the model that the `opus` alias resolves to. An alias is a short name that selects a model without an exact version number. On the Anthropic API, `opus` gives Opus 5.6, though it can give an earlier version in some cases, such as organization restrictions, and aliases update over time.

Malik can run `/status` to see which model he is on. To pin a version, he uses its full name, such as `claude-opus-5-5`.